**Q: I'm rebuilding `data/` from nothing on Docker Compose for a Claude Enterprise MCP tunnel. I assumed setup regenerates the certificates on every host. Right?**

Not on every host. Without a backup, how the certificates come back depends on your case:

* **Your own certificate authority (CA), first host:** copy the CA in with the command from the certificate setup procedure.
* **Your own server certificate, any host:** use the copy command from that same procedure.
* **A CA that setup created, first host:** run setup with a new setup token.
* **An added host:** copy the certificate from the first host instead, unless you use your own server certificate.

Setup therefore runs only on the first host. On an added host it can add a second CA to the tunnel and replace that host's certificate.